Every path on an allowed host and port is reachable by MCP requests from a self-hosted Claude Managed Agents server, at the direction of anyone able to save an agent or start a session. Ports that host a service trusting traffic from your network must therefore stay disallowed. Naming `https://mcp.example.com/tickets` while setting up beta workload authorization grants (per-agent OAuth tokens) does not narrow this, because those requests are not restricted by the `urls` setting.